Partway through a task, a developer finds that one Claude Managed Agents (beta) session should work with a different MCP server or a different tool list. The change can be made for that session alone, as a session-local override, provided the session is `idle` when the request is sent. The fields to send are `agent.mcp_servers` for servers and `agent.tools` for tools. They go in `POST /v1/sessions/{session_id}`, the UpdateSession operation, which handles a new `title` or new `metadata` as well.